**Decision guide: which part of "Claude with Amazon Bedrock" fits your question?**

Four middle parts of the Claude Academy course "Claude with Amazon Bedrock" are easy to confuse when you arrive with a specific need. Match your need to one of them.

**You want Claude to call functions that you write.** Go to "Tool use". It teaches tool functions, JSON Schema for tools, handling tool use responses, running tool functions and sending tool results. Later lessons take up multi-turn conversations with tools, adding multiple tools, batch tool use, structured data with tools, flexible tool extraction and the text editor tool.

**You want to search a body of text and pass the results to Claude.** Choose "Retrieval Augmented Generation", abbreviated RAG. Text chunking strategies and text embeddings come first, followed by the full RAG flow and a lesson on implementing it. BM25 lexical search, a multi-search RAG pipeline, reranking results and contextual retrieval complete the part.

**You need a specific Claude capability.** "Features of Claude" is the place for extended thinking, image support, PDF support and citations. Caching gets two lessons there: prompt caching and the rules of prompt caching.

**You are building an MCP server or client.** The "Model Context Protocol" (MCP) part covers MCP clients, project setup, defining tools with MCP, the server inspector and implementing a client. It then handles defining resources, accessing resources, defining prompts and prompts in the client.

Tool definition appears twice. JSON Schema for tools belongs to "Tool use", while defining tools with MCP belongs to the Model Context Protocol part.